The Anthropic Economic Index measures how AI is actually being used in the economy. Its data can answer questions about AI use across occupations, tasks, and places. People can reach the index in two ways: by asking Claude through a connector in claude.ai, or by going to the full datasets, which are freely available on Anthropic's website.